Money can leak from a refusal-and-retry flow on Claude Platform in four places. The original request may lack the beta, so the refusal has no credit token. The retry may come after the token's 5-minute lifetime. The application may restart an answer that it could have continued from the partial response. Finally, a best-effort retry may go through at the normal price because its token failed. Closing these four gaps is Anthropic's guidance for controlling spend with fallback credit, the beta (`fallback-credit-2026-07-01`) for retrying refused requests on another model.